**Fields of a `tool_use` block**

A `tool_use` block is Claude's request to run a tool, and it has three fields that a tool loop reads. `name` identifies the tool, `input` holds the arguments, such as `{'location': 'London'}`, and `id` identifies this one call, such as `toolu_016w2JwNyoLzMzEVbLpH62xJ`. Parallel calls in the same turn carry different IDs. The `tool_result` block that returns a call's output refers to the call by putting that ID in `tool_use_id`.

```python
# Anthropic Python SDK; tool_result is the tool's output
{
    "type": "tool_result",
    "tool_use_id": tool_use_block.id,
    "content": json.dumps(tool_result),
}
```